**Creating a project in Claude**

A new project, Claude's self-contained workspace with its own chats, knowledge base and instructions, takes a few minutes to set up.

1. Hover over the left sidebar and click "Projects," or go straight to the projects page.
2. Click "+ New Project" in the upper right corner.
3. Give the project a descriptive name, such as "Q4 Marketing Campaign."
4. Add a brief description of the work.
5. Choose visibility: keep the project private or, as a Claude for Work (Team or Enterprise) user, share it with the organization.